**Q: We're moving from the Claude API to a cloud provider. Will I need to look up provider-specific names for the betas we use?**

The names carry over: a Claude beta is called the same thing on every platform that accepts it. What varies is support, because a given platform may not accept every beta. These four platforms take beta names in the `anthropic-beta` header, just like the Claude API:

* Claude Platform on AWS
* Claude Models on Google Cloud (Anthropic managed)
* Claude Models on Google Cloud (Google managed)
* Claude in Microsoft Foundry

When you send several betas to them, use one header with comma-separated names. Before migrating, confirm that your target platform accepts each beta you depend on, since an identical name doesn't guarantee that.